**Folder permission mode per environment (Code in Claude Desktop)**

A folder's permission mode in Code was changed in Claude Desktop v3.6556.1 (2026-10-22) to be saved separately for the local computer, each SSH host and each WSL distribution. Two effects came with the change. Folders set to Bypass permissions start in their default mode until the user picks Bypass permissions again and confirms. On SSH and WSL, earlier picks that were more permissive than the folder's default no longer apply.